A PostToolUse hook with the matcher "Edit|Write" is the most common hook in Claude Code. PostToolUse is the event that runs after a tool call completes, and the matcher determines which tools the hook applies to. With this pairing, the hook fires after Claude uses the Edit or Write tool, and its command runs whichever formatter your project uses. To test it, ask Claude to edit a file and then check that the file was reformatted.